**`claudeAiImport.exportEnabled` in Claude Desktop**

`claudeAiImport.exportEnabled` is a `boolean` subfield of managed configuration that Claude Desktop added in v1.32352.0 on 2026-08-17. It defaults to `false`. When on, it lets users export the chats, Cowork tasks and Code sessions on this computer from Settings > Import & export, producing a zip that another install can import. The subfield has no effect unless `claudeAiImport.enabled` is `true`.

```json
{
  "claudeAiImport": {
    "exportEnabled": "<boolean>"
  }
}
```